**Must I move to Claude Managed Agents just so Claude can query our inventory service?**

No. Tool use covers that from within the Messages API: you give Claude tools, and those tools let it call external services and APIs such as your inventory service.

The choice between the two products turns on something else. The Messages API offers direct model prompting access and is best for custom agent loops and fine-grained control. Claude Managed Agents is a pre-built, configurable agent harness that runs in managed infrastructure, best for long-running tasks and asynchronous work. If you already run your own loop on the Messages API and want Claude to reach an outside system, add tools through tool use and keep your current design.